Four jobs sit on tech lead Kwame's whiteboard: hunt for bugs across the whole repository, move about 500 files to a new framework, settle a library question on which blog posts disagree, and decide how to split a monolith. He wants to know which of them Claude Code can take on at that size.

All four match typical uses of dynamic workflows, the JavaScript scripts Claude writes to orchestrate many subagents in the background. The bug hunt is a codebase-wide audit or sweep. The framework move is a large migration. The library question is research whose sources need cross-checking against each other. The monolith split is a hard plan worth drafting from several independent angles before he commits to one.

Kwame's company uses Claude Code on Amazon Bedrock, where dynamic workflows are available, as they are on all paid plans (Pro users turn them on in `/config`).